# Four Misconceptions About Skills in Claude Managed Agents

Skills are on-demand bundles of expertise. In Claude Managed Agents (beta `managed-agents-2026-04-01`) they are either attached in an agent's `skills` array or loaded from a GitHub repository that a cloud sandbox session mounts as a `github_repository` resource. Four beliefs about them turn out to be wrong.

**"Only custom skills take a version."** The `version` field works for Anthropic skills too, and either kind can be given a specific version number. It is also optional for both. A reference such as `{"type": "anthropic", "skill_id": "xlsx"}` resolves to `"latest"`, and so does a custom reference with no `version`.

**"A repository skill overrides an attached skill of the same name."** Nothing is overridden. If a repository skill shares its name with an attached skill, or with a skill in a second mounted repository, the agent has access to both, and each is announced with its own path.

**"Adding a repository mid-session brings in its skills."** Scanning happens only for repositories that are mounted when the session starts. One that joins a running session is skipped, so its `.claude/skills` content does not load as skills. Mount the repository on a new session to have it scanned.

**"Any `SKILL.md` under `.claude/skills` counts."** Depth matters. Discovery expects exactly one directory level, in the form `.claude/skills/<skill-name>/`, at the repository root:

| Path | Discovered? | Reason |
|---|---|---|
| `.claude/skills/code-review/SKILL.md` | Yes | One skill directory |
| `.claude/skills/SKILL.md` | No | No skill directory |
| `.claude/skills/tools/code-review/SKILL.md` | No | Nested too deep |

Grouping skills into category folders such as `tools/` therefore keeps them out of discovery.